### Fragments or finished values: two views of a tool call in Ruby

*I'm building a dashboard on the Claude API with the Anthropic Ruby SDK. I want a live ticker while Claude fills in tool arguments, but I also need clean values to run the tool afterwards. Do I have to pick one?*

You get both from the same stream. While the response is in flight, tool input comes as fragments: every `Anthropic::Streaming::InputJsonEvent` holds one piece in `partial_json`, which suits your ticker. For running the tool, use the accumulated message, where the `:tool_use` blocks in `stream.accumulated_message.content` carry the input already parsed.

```ruby
# stream: a new stream from client.messages.stream, created with tools:
stream.each do |event|
  print(event.partial_json) if event.is_a?(Anthropic::Streaming::InputJsonEvent)
end

stream.accumulated_message.content.each do |block|
  puts block.input if block.type == :tool_use
end
```